# Briefing: Validating ASM Files Against Official Schemas

**Subject.** This briefing covers validation of Allotrope Simple Model (ASM) output as sketched in the schema overview of the instrument-data-to-allotrope skill, found in the bio-research plugin of Anthropic's knowledge-work-plugins repository.

**Why the manifest matters.** An ASM file is a hierarchical JSON document in two parts. Measurements, organized by technique, make up the data. The manifest is the part that links to ontologies and schemas, and it lives under `$asm.manifest`. In the overview's structural example it holds a `vocabulary` list with `http://purl.allotrope.org/voc/afo/REC/2023/09/` and a `contexts` list with `http://purl.allotrope.org/json-ld/afo-context-REC-2023-09.jsonld`.

**Where the schemas are.** The official ones are at https://gitlab.com/allotrope-public/asm/-/tree/main/json-schemas/adm. By the overview's count the repository includes 65 technique schemas, among them cell-counting, liquid-chromatography, pcr, plate-reader and spectrophotometry.

**The sketch.**

```python
import json
import jsonschema
from urllib.request import urlopen

# Load ASM output
with open("output.json") as f:
    asm = json.load(f)

# Get schema URL from manifest
schema_url = asm.get("$asm.manifest", {}).get("$ref")

# Validate (simplified - real validation more complex)
# Note: Full validation requires resolving $ref references
```

The code imports `json` and `jsonschema`, loads `output.json`, and reads a schema URL from the manifest's `$ref` key.

**Limits.** The comments call the example simplified and state that full validation requires resolving `$ref` references. The sketch ends before any validation call. The structural example's manifest also shows only `vocabulary` and `contexts`, with no `$ref` key.